**Why per-skill overage can add up to less than total spend**

When per-skill overage figures are summed and set against the Cost & Usage API or the organization's spend reporting, the skill total can match or fall short but not exceed them. The comparison is valid because the basis is the same: metered overage spend after discounts and before credits. The shortfall is spend that no skill was attributed, such as a day on which a member invoked no skills. The per-skill figure, which spreads each member's daily overage over the skills they used, is `estimated_overage_spend` in Get Skill Usage (`GET /v1/organizations/analytics/skills`, Claude API, Claude Enterprise, `read:analytics`).